**`README.md`, `tokens.json`, and `tokens.css` for a handwritten design system**

`README.md`, `tokens.json`, and `tokens.css` are the three files to write when creating a design system yourself for Claude Desktop on third-party (3P) 5.11492.0 or later, instead of using the **draft-design-system** skill. Three rules apply to `tokens.json`. Its structure stays as defined, with `version`, `color`, `type`, `spacing`, and `radius` at the top level. Each name is used only once. Colors are written as hex, `rgb()`, `hsl()`, or `oklch()`, as in this hex token:

```json
{ "name": "ink", "value": "#1f2933", "usage": "Text on surface." }
```